**Q: I ended my Claude Desktop SSH session on our Windows box and figured everything shut down with it. A coworker says there are still processes running under my account. Is that expected?**

Yes, it can happen on a Windows remote machine. Ending a Claude Desktop SSH session doesn't guarantee that everything has stopped, because programs that Claude Code started during the session can keep running. After a session ends, check the machine for them.

The helper is another process that you may find. It's the program that Claude Desktop installs by default alongside Claude Code, in `~/.claude/remote/`, and on a Windows remote machine it doesn't stop on its own.